**I've been reading through the single agent loop kit and can't find a model name or a token price set anywhere in the code. Is that an oversight, or am I missing a config?**

It is deliberate. The CLAUDE.md in anthropics/single-agent-loop-kit has a rule of "No model ids and no prices in code or docs." The model is taken from `KIT_MODEL`, and prices are passed as arguments to the `compare.py` script. There is a single exception, which is a record of a run, meaning an example's results and the write-up that goes with them. Such a record does name the public model id that produced the numbers. Outside those records, a change to the kit should not add either a model id or a price.